The Sandstone connector for Claude works through the Sandstone API, which uses GraphQL. It is limited to the workspace and permissions of the signed-in user. Sandstone, a system for legal departments, directs these details to IT teams in its Claude marketplace listing, and the technical documentation for the connector is at https://docs.sandstone.com/mcp.